**Troubleshooting effort on Claude Platform**

Effort is the parameter that sets how many tokens Claude spends per response. These entries cover common surprises.

**"I set `low` and Claude still thinks."** This is expected. Effort signals behavior and does not impose a strict token budget. At lower levels Claude keeps thinking on sufficiently hard problems, just less. Effort remains the recommended way to steer thinking depth where adaptive thinking is available.

**"My agent makes fewer tool calls after I lowered effort."** Effort applies to all response tokens: text, thinking when active, and tool calls with their function arguments. Fewer and terser calls follow from a lower level, with or without thinking.

**"Lowering effort on Claude Fable 5.2 didn't shorten the replies."** On Claude Fable 5.2 and Claude Mythos 5.2, effort hardly affects reply length. Ask for the length and tone you want in the prompt. On these models, also give `max_tokens` plenty of room at `high` or above, since it is a hard limit on thinking plus response text, and choose levels with an effort sweep on your own evals instead of reusing Claude Fable 5.1 values.

**"Claude Opus 5.6 returns a 400 error after migration."** Look for `thinking: {"type": "disabled"}`, which fails at every effort level on that model. Drop the `thinking` field. Retest effort as well: the default sits one level below that of Claude Opus 5 and earlier Opus models, and thinking per level differs from Claude Opus 5.5.

**"The same model acts differently in Managed Agents."** For some models, the default effort in Claude Managed Agents differs from the Messages API default. Set `effort` on the agent's model object or in the session's model override.